**What do I pass to empty out a Claude Tag Bundle's repository list?**

*I'm new to this. Our team uses Go, Java, and the CLI, and I want the right syntax for each.*

Send your client's empty list to Update Bundle Repositories, which is part of the Claude Tag API (beta, Claude Enterprise organizations only). The general form is `[]`. In Go, write `[]string{}`, and in Java, write `List.of()`. Those values work for both of the Bundle's lists: the write access list and the read-only list.

The CLI has a separate flag for each list. To clear write access, pass:

```
--repository '[]'
```

To clear the read-only list, pass:

```
--read-only-repository '[]'
```

Leaving a list out of the request doesn't clear it.